**Why Claude sometimes answers without using an available tool**

Creative tasks, conversational turns, and questions about stable knowledge get a direct response from Claude, even when the Claude API request includes tools. A tool call needs a request that matches what the tool is described as doing, along with an answer that the context doesn't yet contain. Given a `get_weather` tool, Claude Opus 5.6 calls it for "What's the weather in San Francisco?" and replies in text once the result is in the conversation. This pattern is the behavior of `tool_choice` set to `{"type": "auto"}`, the default.